**What is the Ads Reporting & Optimization plugin I keep seeing in the Claude marketplace?**

Ads Reporting & Optimization - Automations.app is a Claude marketplace plugin made by Automations.app and filed under two categories, Marketing and Finances. It bundles 18 skills, all of them read-only. According to its listing, those skills cover cross-channel ads reporting, KPI normalization, pacing, creative and conversion diagnosis, attribution, and optimization recommendations. Each skill targets a narrower job: ads-attribution handles attribution, ads-creative-review handles creative performance, and ads-cross-channel-scorecard builds a scorecard that spans channels.